Listing `code_execution_20260120` under `allowed_callers` is the opt-in step for programmatic tool calling, the Claude API feature in which Python written by Claude calls your tools from a sandboxed container. The entry works together with the code execution tool, which must appear in the same `tools` array at version `code_execution_20260120` or later. In this list for the Anthropic Python SDK, `get_expenses` becomes callable from Claude's code. The field guides Claude but does not block direct calls at the API level, so your client should still handle a direct `tool_use`.

```python
tools = [
    {"type": "code_execution_20260120", "name": "code_execution"},
    {
        "name": "get_expenses",
        "description": "Return the expense line items for one employee as JSON objects.",
        "input_schema": {
            "type": "object",
            "properties": {
                "employee_id": {"type": "string", "description": "Employee to look up"}
            },
            "required": ["employee_id"],
        },
        "allowed_callers": ["code_execution_20260120"],
    },
]
```